**Lab Exercise: Three Checks Before You Edit an `anthropic` Requirement in Python**

You have inherited a Python project that calls Claude through the `anthropic` SDK, and you are asked to move it from 0.x to 1.x. Finish these checks before changing the manifest.

**Check 1: what the project has.** Find the `anthropic` line in whichever files exist: `pyproject.toml`, `requirements*.txt`, `setup.py`, `setup.cfg`, `Pipfile`, `uv.lock`, `poetry.lock`. That line is the declared requirement. If a project environment is available, print the installed version too:

```bash
python -c "import anthropic; print(anthropic.__version__)"
```

When no file declares the package, as in a bare scripts directory, do not create a manifest. Note the install command instead.

**Check 2: the interpreter.** Version 1.x supports Python 3.10 and up. Write down every place where the project still names 3.9.

**Check 3: what has been published.** Either command lists the releases; with the second, read the keys under `releases`:

```bash
pip index versions anthropic
curl -s https://pypi.org/pypi/anthropic/json
```

Target the newest 1.x in the list.

**Discussion.** Check 3 has three outcomes. If a 1.x release appears, go ahead. If none appears, stop, because a requirement for an unpublished version cannot be installed. If there is no network, write the range below and flag it as unverified:

```text
anthropic>=1,<2
```

The lower bound excludes every 0.x release and the upper bound excludes 2.x, which keeps the project on the 1.x line.